A busy store can hold far more history than one investigation needs. With Claude Managed Agents memory stores (public beta), you can restrict the list of memory versions, the immutable snapshots written on each change, by file, by type of change, by session, by API key or by time window. The matching `memory_versions.list` parameters, in that order, are `memory_id`, `operation`, `session_id`, `api_key_id` and the pair `created_at_gte` / `created_at_lte`. Python example for one session:

```python
for v in client.beta.memory_stores.memory_versions.list(store.id, session_id=session_id):
    print(f"{v.id}: {v.operation}")
```